**Q: I'm a little nervous about this. If I read my marketing-monday brief and like it, I still have to approve each review reply separately before it goes public, correct?**

Correct. The marketing-monday skill in Anthropic's Small Business plugin tells Claude that nothing posts publicly without the owner reading it first, one review at a time. The gate stays intact even though the review step is chained with others: "a merged brief does not become blanket approval to reply on the owner's behalf." Outreach to lapsed customers is also kept out. If the list of customers who have gone quiet is worth working, the skill points you to `/reactivate` instead of starting win-back drafts inside the brief.